To find which OAuth scope goes with a given Zoom Meeting API endpoint, a developer needs a table of endpoints and scope names. Those names are built from colon-separated parts: a product, an action and a resource, sometimes followed by `:admin` or `:master`. In `meeting:read:summary:master`, for instance, `meeting` is the product, `read` the action and `summary` the resource; `meeting:read:summary` and `meeting:read:summary:admin` are its sibling forms. The partner-built Zoom plugin in anthropics/knowledge-work-plugins keeps this mapping in its granular scopes reference, `skills/oauth/references/granular-scopes.md`.